The Cloudflare Containers demo in the anthropics/claude-quickstarts repository, found at `managed-agents/self-hosted-sandboxes/cloudflare-containers/`, runs managed-agent sessions in Cloudflare Containers. Its entry point is a Cloudflare Worker written in `src/index.ts`. Anthropic sends that Worker the `session.status_run_started` webhook, and the Worker verifies the delivery with `client.beta.webhooks.unwrap()`. It then drains the work queue of the self-hosted environment, which is an environment that acts as a queue of work rather than a sandbox template. Every session the Worker claims gets a container of its own.